A Developer API key is the kind of Claude API key that works with APIs that call Claude, such as Messages. It appears under a shorter name in the Claude Console, which labels it "API key" and lists these keys on the **API keys** page. Developer API keys come in several types, among them personal keys and service account keys.